**Q: What triggers clarifying questions during setup of the anthropics/healthcare clinical trial skill?**

Anthropic's Clinical Trial Initialization Skill, the opening step of the clinical-trial-protocol skill, names five situations in which Claude should ask the user for clarification about the intervention (the device or drug under study):

- The intervention description is vague or lacks technical details.
- The intended use could apply to multiple different clinical scenarios.
- It is unclear what the primary clinical objective should be.
- The patient population or disease stage is ambiguous.
- Key information about how the intervention works is missing.

These questions belong to Step 2.6, which is optional and meant only for cases where clarity is needed.